Tomás teaches an evening programming class, and he wants his students to explore an unfamiliar project with a search tool during a single session. His worry is time: if every student has to sign up for an account, obtain a key and configure something, the hour will be gone before anyone searches anything.

For KARP Inspector Lite, a plugin that brings semantic codebase search to Claude Desktop, the Claude marketplace listing makes a direct claim on this point: "Zero API keys, zero setup." An API key is a credential used to access an outside service, and according to the listing none is required, nor is any setup. That is the listing's own description of the plugin. If it holds for his class, Tomás's students using Claude Desktop can skip key collection and configuration and get straight to finding code by meaning.